An EFS-on workspace, meaning one with Enterprise Frontier Safeguards enabled, carries customer traffic for a company that offers EFS on Claude Platform. It may need a companion. The optional second workspace has EFS off and Human Review on, where Human Review is an Anthropic team's review of what safety monitoring finds. That second workspace is for customers who aren't eligible for EFS, and the company must create it before serving any of them.